Operating, investing and financing activities fill one tab of the financial model for an equity research initiation report, while assets, liabilities and equity fill another. Each has to carry past figures as well as projections, with every line item present. These are, respectively, the Cash Flow Statement and the Balance Sheet tabs, two of the six required in the Task 2 Excel workbook of the initiating-coverage skill that Anthropic publishes in its financial-services GitHub repository.